**Microsoft's OpenSSH Server for Claude Desktop on Windows hosts**

Microsoft's OpenSSH Server is the SSH server to use on a Windows host for Claude Desktop SSH remote sessions. In such a session, Claude Desktop runs a remote server and the Claude Code engine on the host. The choice of SSH server affects what happens when the connection drops: with any other SSH server on Windows, the engine doesn't survive the dropped connection.